A `tool_result` block with `"is_error": true` is the failure report for the Claude API's text editor tool, `str_replace_based_edit_tool`. The tool runs client-side, so your application executes each command and describes whatever went wrong. The block travels in a `user` message, its `tool_use_id` repeats the ID of the call that failed, and its `content` holds the error text.

```json
{
  "role": "user",
  "content": [
    {
      "type": "tool_result",
      "tool_use_id": "toolu_01A09q90qw90lq917835lq9",
      "content": "Error: No match found for replacement. Please check your text and try again.",
      "is_error": true
    }
  ]
}
```